Olga is writing the code that parses the Claude API's reply after her support dashboard edits a customer record. She had assumed she'd get a bare confirmation, and now needs to know which fields to map.

The record is a user profile, describing an entity that a platform serves. The beta Update User Profile endpoint, `POST /v1/user_profiles/{user_profile_id}`, returns a `BetaUserProfile` object. Its fields include `id`, `type`, `access_type`, `name`, `metadata`, `external_user_details`, `policy_attestations`, `enforcement_status`, `enforcement_actions`, `programs`, `created_at` and `updated_at`. The nested `external_user_details`, the platform's stated details about the entity, looks like this in a sample response:

```json
{
  "external_user_details": {
    "account_status": "active",
    "country": "US",
    "email_hash": null,
    "entity_type": "business",
    "name_hash": null,
    "onboarded_at": "2024-11-02T08:15:00Z",
    "reference_id": "user_12345"
  }
}
```

Her parser should allow for null values, as `email_hash` and `name_hash` show here.